**Calls stay open after a chat message**

An open call generally remains open, and a running script keeps running, when new text from the user arrives in a Claude Managed Agents session with async tools (beta). The exception is after some stops. A call that is waiting to be allowed or denied also gets neither decision from that text, so the client still has to confirm or deny it. These limits belong to the `user.message` event.